Hackathon week at a language-learning app multiplied staff use of Claude, and the internal stats job, which makes a single request per time range, reported totals that looked too low. The response it saved contains `has_more: true`, a field the job ignores.

In the Compliance API Activity Feed, a page holds at most 5,000 activities, and `has_more: true` means the time window might contain more than one page. To drain the window, keep the same bounds and pass the response's `last_id` as `after_id`:

```bash
# LAST_ID holds last_id from the previous response
curl --fail-with-body -sS -G \
  "https://api.anthropic.com/v1/compliance/activities" \
  -H "x-api-key: $ANTHROPIC_COMPLIANCE_ACCESS_KEY" \
  -H "anthropic-version: 2026-10-21" \
  --data-urlencode "created_at.gte=2026-04-20T07:00:00Z" \
  --data-urlencode "created_at.lt=2026-04-20T08:00:00Z" \
  --data-urlencode "limit=5000" \
  --data-urlencode "after_id=$LAST_ID"
```

Repeat until `has_more` is `false`, passing the cursor value along without parsing it. The alternative to paging is choosing a smaller time window.